**When a path needs a prefix in `ant`, and when it doesn't**

Uploading a report and loading a prompt from disk both involve a path, but the Claude API's `ant` CLI writes them differently. A flag that expects a file path needs nothing extra, as in `ant files upload --file ./report.pdf`. Placing file contents inside a string field, whether in a structured flag value or a document on stdin, calls for a quoted path starting with `@`. This beta command shows that form:

```bash
ant beta:agents create \
  --name "Researcher" --model '{id: claude-opus-5-6}' <<'YAML'
system: "@./prompts/researcher.txt"
YAML
```